**My token count is higher than the text I put in the tool results. Where's the extra coming from? (Async tools, `claude-opus-5-6`.)**

Token counting supports async tools and follows the same rules as a Claude Messages API request, so it measures more than your own text. The count includes:

- the wait tool, which you declare in `tools` so Claude can pause until a result arrives
- the short text the API adds to running results (`status: "running"`) and late results (the follow-up `tool_result` for the same call), including one or two tokens for each line of output in a late result
- any call that Claude still receives after a compaction summary

You don't write or parse the added text, but it counts toward input tokens.